**A change detector that misses tool restrictions**

Yuki, a DevOps engineer at a Claude Enterprise game studio, polls the connected servers and posts to chat when a timestamp moves. An owner blocked one tool yesterday, yet no alert fired.

In the Connectors API (beta, Claude Enterprise only; `GET /v1/organizations/connectors` with `anthropic-beta: ce-connectors-2026-09-16`), a connector's `updated_at` records when its name, URL or other settings last changed. Setting a tool restriction alone does not change it. To catch restrictions, Yuki stores each connector's `tool_policies`, the per-tool limits the owner sets, and compares them between runs.

Her alert also names who made a change, using `updated_by`. That field is a `user_actor` (a member) or an `api_actor` (an Admin API key). It is null until someone has changed the connector's own settings, and also when the last change was Anthropic's, so her message handles null.